**Choosing who runs the first agent experiment**

The best group for a first trial with an AI agent is a small one whose members trust each other highly and have a joint project to finish. In numbers, that means between three and five people, a single agent, and one collaboration space that they all use. This is the first step of the getting-started checklist in Claude Academy's course "Building effective human-agent teams."